**How is the URL formed for an MCP tunnel route to my SSO server in Claude Enterprise, and what does the route open up?**

Combine the route's name with the tunnel domain shown on the tunnel's page in claude.ai. Take this route:

```yaml
routes:
  auth: https://sso.example.corp:8443
```

Claude reaches it at a URL such as `https://auth.abc123.tunnel.anthropic.com`. That URL carries no port, and the route doesn't need a connector.

The exposure is wider than the OAuth paths. Each path on `sso.example.corp:8443` becomes available to Claude and to any process that can reach the tunnel's proxy. Where possible, point the route at an address that serves only the OAuth endpoints.